**Q: I created a Claude Managed Agents session with the `ant` CLI. What's the command to actually say something to the agent?**

A message to the agent is sent as an event of type `user.message`, using `ant beta:sessions:events send`. Copy the `id` that `ant beta:sessions create` returned into `--session-id`, and describe the event with `--event`. The event's `content` is a list of blocks, and here it holds a single text block:

```bash
ant beta:sessions:events send \
  --session-id session_01JZCh78XvmxJjiXVy3oSi7K \
  --event '{type: user.message, content: [{type: text, text: "Summarize the benefits of type safety in one sentence."}]}'
```

After the agent has replied, `ant beta:sessions:events list` with the same session ID lets you read the exchange.